A full-length response of 300,000 tokens is slow to produce, and Claude can spend upward of an hour on it. That time counts within the 24 hours available for processing a Message Batch, so developers should keep the window in view when they plan such jobs. The price needs no special treatment, since ordinary batch pricing covers these requests. Both points apply to extended output, a beta available only through the Message Batches API.